**`async: true` on a PostToolUse command hook after an interrupt**

Setting `async: true` on a Claude Code `PostToolUse` command hook, a shell command that runs after a tool completes, lets a long hook finish after a `Ctrl+Enter` interrupt. Without it, when `Ctrl+Enter` ends the turn during a running tool, the hook has 10 seconds, and Claude Code kills it once they pass, regardless of its `timeout`. The setting has a cost: an async hook can't block the tool result or rewrite it.